**The update endpoint as a rollback tool**

`POST /v1/memory_stores/{memory_store_id}/memories/{memory_id}` edits an existing memory in a Claude Managed Agents memory store (beta), and it also performs rollbacks, because the API has no dedicated restore endpoint. First retrieve the memory version you want, an immutable snapshot with a `memver_...` ID. Then send that snapshot's `content` through update. In the Python SDK, where `version_id` identifies the chosen snapshot, `mem` is the live memory and `store` is its memory store:

```python
version = client.beta.memory_stores.memory_versions.retrieve(
    version_id,
    memory_store_id=store.id,
)
client.beta.memory_stores.memories.update(
    mem.id,
    memory_store_id=store.id,
    content=version.content,
)
```